**Where `assume_role` with `session_name` must be set**

`assume_role` with `session_name` gives each developer their own AWS session in the Claude apps gateway, and it is configured per upstream. For per-developer AWS cost attribution, add it to every `bedrock` upstream and every `mantle` upstream in `gateway.yaml`. The exception is any upstream that authenticates with `aws_bearer_token`: it can't take `assume_role`, so its requests remain under one principal. `assume_role` needs Claude Code v2.1.281 or later on `bedrock` upstreams and v2.1.318 or later on `mantle` upstreams.